*"Flag only important problems" is the whole filter in my Claude Sonnet 5 review prompt. There's no second stage and I don't want one. Can I improve it?*

Replace "important" with a threshold that names what qualifies. When Claude Sonnet 5 is meant to self-filter, that is, find issues and choose which to report in a single pass, the reporting threshold should be concrete instead of qualitative. For example:

```text
report any bugs that could cause incorrect behavior, a test failure, or a misleading result; only omit nits like pure style or naming preferences.
```

This version lists the consequences that earn a report and limits the omissions to nits. The precision matters because Claude Sonnet 5 might follow a stated bar more faithfully than earlier models, dropping real findings it judges to be below it.